**Opposing counsel marked their demand as a settlement communication. I take it the litigation-legal triage just treats it as protected from there?**

It does not. The `/demand-received` skill in Anthropic's claude-for-legal litigation-legal plugin states that "protection attaches from conduct and context, not merely from labeling." The skill tells Claude to research the settlement-communication protections that apply in the forum, which means FRE 408 in federal court and the state equivalent otherwise. Claude is then to capture two separate things: the label on the demand, if there is one, and a first-pass read of whether the substance is in fact a compromise discussion. The marking on your letter would be noted, and its content would still be examined.